**Decision guide: tool-based or top-level search results in the Claude Messages API**

The Claude Messages API accepts `search_result` blocks, which hold your own citable content with a source and a title, through two routes. A custom tool can return them in a `tool_result`, or your application can place them directly in a user message as top-level content.

*Does the search need to happen during the conversation?* Choose the tool route. It fits real-time searches and dynamic retrieval-augmented generation (RAG) applications. Keep the tool selective: sending back only the most relevant hits guards against context overflow.

*Are the results already in hand before you call the API?* Choose top-level content. Pre-fetched results can go straight into the user message. This route also serves well for processing multiple search results at once.

*Are you checking how citations behave?* Top-level content is again the better fit, because you can test against content you already know.

*Must other kinds of content travel with the results?* A user message is flexible here: text, image and document blocks, or any other content block, can accompany top-level search results. A `tool_result` that contains search results must contain nothing else.

*Will the same results be sent on many requests?* Add `"cache_control": { "type": "ephemeral" }` to the search result block, next to its `citations` field. Prompt caching then lets the block be reused across requests, which lowers cost and latency on repeats. Prompt caching has its own requirements, including minimum cacheable lengths.

The two routes can also be combined in a single conversation, and Claude cites from either one.